A build engineer named Tomás wants an unattended job to run one known command, `npm test`. He knows ahead of time what the job needs, yet the command keeps being denied.

Allow rules in Claude Code fit this case, because they list in advance the tool calls to approve. They matter because, in v2.1.302 or later, a `claude -p` or Agent SDK run with no permission mode set starts in Manual mode (`default`), where calls that need approval are denied unless something approves them. Tomás passes the rule with `--allowedTools`:

```bash
claude -p "run the test suite" --allowedTools "Bash(npm test)"
```

In an Agent SDK program, he would set the SDK's allowed-tools option instead. Other calls that need approval are still denied unless another allow rule, a hook, a `canUseTool` callback, or `--permission-prompt-tool` approves them.